`iq_team:write:admin` is a Zoom classic OAuth scope in the Zoom IQ group, described as "team resource read&edit". The Zoom plugin's `classic-scopes.md` reference (anthropics/knowledge-work-plugins) associates it with Create Team, Delete Team, Update Team name and Move team to new parent. It also covers assigning and unassigning both team members and team managers, and granting or removing additional access, either for the current team or for target teams.